Priya plans quarterly upgrades for a logistics company's support bot. She keeps a spreadsheet of the dates on which each Claude model will stop being available, typed in once and never checked again.

The Claude API's List Models endpoint (beta, `GET /v1/models`) can feed that spreadsheet directly. Every model in the `data` array has a `retires_at` field: an RFC 3339 datetime string holding the retirement date that is currently scheduled. The schedule can be revised until the retirement actually occurs, so Priya should re-read the field regularly instead of copying it once.

A `null` value needs careful reading. It appears while the model's `lifecycle` is `active`, and also whenever no retirement has been scheduled.

```bash
curl https://api.anthropic.com/v1/models \
    -H 'anthropic-version: 2026-10-21' \
    -H "Authorization: Bearer $ANTHROPIC_API_KEY" \
  | jq '.data[] | {id, lifecycle, retires_at}'
```